**Who builds the parameters of an MCP call in a Claude Code plugin**

When a plugin command needs a Model Context Protocol (MCP) tool to create an Asana task, the structured call comes from Claude. Every MCP tool has a schema that defines its parameters, and Anthropic's plugin-dev toolkit states that Claude automatically shapes calls to fit that schema. The toolkit illustrates this with an internal object that names the tool and nests the parameters under `input`, excerpted here:

```typescript
toolName: "mcp__plugin_asana_asana__asana_create_task",
input: {
  name: "Review PR #123",
```

The explanation appears under "Calling Tools with Parameters" in the tool-usage reference of the mcp-integration skill.